Priyanka tests software for a small logistics firm. One afternoon she reproduces a flaw in Claude Code, Anthropic's agentic coding tool for the terminal, and confirms that it is a real security weakness. She wants to know where to send her findings so that they reach the right people.

The answer is in SECURITY.md, the security policy file of the anthropics/claude-code repository on GitHub. It says that Anthropic's security program is managed on HackerOne, and it asks that any validated vulnerability in Claude Code be reported through the HackerOne submission form.

Since she has already confirmed the issue, Priyanka's report fits the policy's wording of a "validated vulnerability." She opens the form at this address and submits it there:

```
https://hackerone.com/4f1f16ba-10d3-4d09-9ecc-c721aad90f24/embedded_submissions/new
```